A construction estimator turns blueprint notes into material lists. Its requests name a model and little else. After changing from Claude Sonnet 5.5 to Claude Sonnet 5.6, the developer notices the answers feel different, yet every call succeeds.

One likely cause is the default effort level, a setting tied to how much thinking the model does. With nothing specified, Claude Sonnet 5.5 runs at `high` and Claude Sonnet 5.6 runs at `medium`. The API returns no error about the change. To stay at `high` on Claude Sonnet 5.6, set the level explicitly in the request.

Setting `high` doesn't reproduce the old behavior exactly, because a level doesn't mean the same amount of thinking on each model. The better step is to run a set of real blueprint jobs at several effort levels on Claude Sonnet 5.6 and choose from those results.